Coralogix is a plugin listed in the Claude marketplace, at claude.com/marketplace/plugins/coralogix. Its listing gives its purpose in one line: "Explore and debug your Coralogix observability data". The data in question is the logs, metrics and traces that a team has in Coralogix, and the plugin makes that data available for Claude to work with. The listing page carries an "Add to Claude" link.